The Security posture results response from Claude Platform's Compliance API has five top-level fields. `type` is always `security_posture`, and `organization_id` is the organization's UUID. `evaluated_at` gives the time at which every control was evaluated. `comments_status` reports whether attestation comments were read, with `not_enabled` as one example value. `controls` is an array of objects describing the organization's security controls, and it is never empty.